A backend developer has the Minecraft server and the bot from the Agent Battle workshop (anthropics/cwc-workshops) running on her laptop. Before connecting any model, she wants proof from the terminal that she can both see what the bot sees and make it do something.

Two `curl` calls to the bot's HTTP API on port 8088 cover this. The first reads the bot's state and formats the JSON with `jq`. The second posts an action, here `chat` with the text "hello world".

```bash
curl -s localhost:8088/state | jq .

curl -s -XPOST localhost:8088/action \
  -H 'content-type: application/json' \
  -d '{"name":"chat","args":{"text":"hello world"}}'
```

These are the same two endpoints, `GET /state` and `POST /action`, that a Claude tool-use loop is meant to drive, so her manual test exercises the interface the loop would use.